**Should the Keycloak client ID match the deployment's issuer URL?**

*It seemed tidy to reuse the issuer URL of our self-hosted Claude Managed Agents deployment as the ID of the client that accepts its workload authorization grants.*

Choose a different ID: the client's ID must not be the deployment's issuer URL. That URL belongs on the identity provider that represents the deployment. Configure the client like this:

* Turn **Client authentication** on.
* Make **JWT Authorization Grant** the only flow.
* Allow the identity provider that you added for the deployment.
* On **Credentials**, select **Signed JWT**.
* On **Keys**, import the deployment's key set as a **JSON Web Key Set**.

The client also needs its client scopes cut down to `basic`, **Full scope allowed** turned off in the dedicated scope, and a **Custom audience mapping**.